**`current_value` as a marker of manual controls**

`current_value` holds a control's present value as English display text in the Claude Compliance API security posture response. It has a second use. Controls come in three kinds (automatic, manual and information-only), and no field in the response names the kind. The status `failed` can belong to an automatic or a manual control, so it does not settle the question alone. For a control whose `status` is `failed`, a `current_value` of `null` marks the control as manual.